Snippets for a GrowSurf referral or affiliate program come from three tools that Claude can use: `growsurf_api_library_snippets` for API library snippets, `growsurf_client_snippets` for client snippets and `growsurf_embeddable_element_snippet` for an embeddable element. Screenshots of a referral flow have a separate tool, `growsurf_capture_referral_flow_screenshots`. These four tools are listed under the GrowSurf plugin in the Claude marketplace.